**Q: Drop effort or drop to a cheaper model: which saved more?**

In Anthropic's first tau2-bench retail search, run with the Claude API skill's `hillclimb` command, the model switch gave the larger saving. The baseline was Claude Opus 5 at the default effort, costing $0.142 USD a task and passing 76.0% of held-out tasks. Setting that model's effort to `low` brought the cost to $0.119 USD, 17% cheaper. Moving next to Claude Sonnet 5, still at `low`, brought it to $0.055 USD, 61% below the baseline, with a 75.4% pass rate. The 61% figure therefore includes both changes. These results come from one workload with prompt caching on, and from earlier Opus and Sonnet models.